A finance analyst at a commercial insurer is building a staffing estimate and needs to know what time savings the makers of an automated review tool actually claim, so that she can label the numbers correctly in her spreadsheet.

For the `prior-auth-review-skill` in Anthropic's anthropics/healthcare repository, the SKILL.md file gives its value proposition in two figures. It says the skill reduces prior authorization (PA) review time from 30-60 minutes to under 5 minutes, and that it enables auto-approval for 40-60% of clear-cut cases. The second figure is a share of clear-cut cases, not of all requests.

Both numbers are the skill's own stated aims, so she should attribute them to SKILL.md. Her estimate also has to keep reviewer time in it, because the README requires human review of every AI-generated recommendation before it becomes a final decision.